A newsroom developer has a script that saves reporters' claude.ai chat attachments onto a shared drive. It joins the target folder with whatever name the file carries and writes there. A colleague asks what would happen if a name contained slashes or looked like a command-line option.

File names returned by the Compliance API for Claude Enterprise should be treated as untrusted before they become an output path. That holds whether the script reads the `filename` field from Get chat messages or Get file metadata, or decodes the `filename*` value in the download's `Content-Disposition` header.

Three checks belong ahead of the write. First, keep only the base name, dropping any directory portion. Second, allow only characters that are safe on the filesystem in use. Third, refuse any name that begins with `-` or `.`. A name that passes can go to curl's `--output` option.